The morning after a card-decline spike, a payments analyst sees that the numbers still look bad even though customers are paying normally, and he asks whether the trouble is ongoing. The fictional `weather-week.md` example in Anthropic's anthropics/oncall-kit repository handles this with a backlog discount. Its weather routine rates checkout health as a mood. On Wednesday at 09:40, the decline-rate p90 is still elevated because Tuesday's spike is draining through the trailing window, while the current-health signals are all green.

The routine sets `backlog_discount_applied=true` and caps the mood at `partly_cloudy`. The flip of that flag fires gate 6, one of the routine's posting conditions, so an update goes out with the trigger "elevated numbers are backlog, not live". The discount applies under both conditions together: a trailing-window metric still carrying an earlier spike, and green signals for current health.